**Minimum .NET target for calling Claude from C#**

*Our shared class library targets .NET Standard 2.0, and we'd like it to talk to Claude. Is that too old for the Anthropic SDK? We also care about `IChatClient` support.*

That target is fine. The Anthropic C# SDK requires .NET Standard 2.0 or later, so your library sits exactly at the minimum and qualifies. The SDK gives .NET applications written in C# access to the Claude API, and it comes with `IChatClient` integration, which answers your second point. Install it from NuGet as the `Anthropic` package at version 10 or later, since versions 3.X and below of that package are the earlier community-built tryAGI client.